**A `read_manual` lookup tool on the Claude API**

`read_manual` is an example of a custom lookup tool that holds large, rarely used reference material outside the system prompt. In the Claude Cookbook's insurance claims agent, it exposes an underwriting manual of about 11K tokens, and Claude calls it for one section when a claim turns on a specific rule. Input tokens drop because the manual no longer sits in every request. The trade-off is that each lookup costs a tool turn. In this Python definition, `_tool` is the notebook's own helper for building a tool from a name, a description and parameters:

```python
read_manual = _tool(
    "read_manual",
    "Look up a section of the underwriting manual.",
    {"section": "Section number or heading, e.g. '4.2' or 'Exclusions'"},
)
```